Oskar's upload tool sends a zipped plugin collection for checking and adds a small text field with the team name. It gets a 400 back. A teammate's much larger zip gets a 413.

Both errors come from the body rules of Validate Plugin Marketplace Archive in the Plugins API for Claude Enterprise organizations. The form-data body holds exactly one file part, named `archive` and sent with a filename:

```bash
-F 'archive=@/path/to/archive'
```

Any other form field, a second archive part, or a part with no filename returns a 400, so Oskar must remove the team field. The file is a `.zip` of the marketplace directory, DEFLATE- or STORE-compressed and at most 32 MB; anything larger returns a 413. Its contents may sit at the root or inside one wrapping folder, the layout a Git host's download produces.